`POST /v1/organizations/invites` handles seats automatically on Claude Enterprise plans that draw members from a finite seat pool. Each invite takes a seat from the lowest tier that has one available, and this Admin API endpoint offers no tier parameter to override the choice. With no seat free, it returns 400 and does not buy one. The fix is to add seats in the organization's plan management, then retry.